A data engineer, Farah, notices that her export of the company's Claude Enterprise Plugins is sometimes short. Her loop stops as soon as a response contains fewer items than she asked for.

That stopping rule is wrong for List Plugins (`GET /v1/organizations/plugins`) in the Claude API. Each response has `data`, an array of Plugins, and `next_page`, a token or null. A page may hold fewer than `limit` Plugins, even none, while `next_page` is still set. Farah's loop should pass the token as the `page` query parameter (maximum length 2048) and end only when `next_page` is null.

```bash
curl 'https://api.anthropic.com/v1/organizations/plugins?page=page_MjAyNi0wOS0xNlQxNDowNTowOVo' \
    -H 'anthropic-version: 2026-10-21' \
    -H "Authorization: Bearer $ANTHROPIC_API_KEY"
```

The Plugins API is not offered to Claude Platform (Claude Console) organizations or to organizations with HIPAA readiness enabled.